# Worked example: improving a question-answering system over product manuals

A team wants Claude to answer questions from a library of product manuals, and it works through 2024 Claude Cookbook recipes in order.

**Drafting.** The team has no prompt, so it uses Metaprompt (March 2024), a prompt engineering tool that generates starting prompts and so solves the blank-page problem.

**Measuring.** Lacking test questions, the team creates synthetic cases with "Generate synthetic test data for your prompt template" (August 2024). It then follows "Building evals" (March 2024) to set up an evaluation system for Claude's performance on key metrics.

**Running the tests.** The test set is large and nobody needs instant replies, which suits the Message Batches API. That API handles large volumes of Claude requests asynchronously, at the 50% cost reduction given in the October 2024 recipe "Batch processing with Message Batches API". At that rate, a run that would otherwise cost $40 costs $20.

**Improving retrieval.** The system uses retrieval-augmented generation (RAG), which fetches relevant chunks of the manuals for each question. The team applies summary indexing and reranking from "Retrieval augmented generation" (July 2024). It then adopts contextual retrieval from "Enhancing RAG with contextual retrieval" (September 2024), which raises accuracy by adding context to chunks ahead of embedding and uses prompt caching.

**Considering finetuning.** One engineer proposes a finetuned model. The Cookbook's August 2024 tutorial on the subject walks step by step through finetuning for custom tasks, and the team notes its scope: it covers the older Claude 3 Haiku model on Amazon Bedrock.